# Dialogue: monitoring multi-agent work in Claude Code

**Dana:** I set "Dynamic workflow size" to small in `/config`. Does that fix the maximum number of agents?

**Omar:** It doesn't. Claude Code 2.1.202 added that setting on July 6, 2026 as an advisory guideline. It steered how large Claude generally made dynamic workflows, with small, medium or large agent counts, and no cap was enforced.

**Dana:** Then how do I see what a run actually did?

**Omar:** Look at the OpenTelemetry data. The same version put `workflow.run_id` and `workflow.name` attributes on telemetry from agents that a workflow spawned. They were added so that a run's activity could be pieced back together.

**Dana:** That helps afterwards. I also run background sessions in `claude agents`, and I want to hear about them as things happen.

**Omar:** Version 2.1.198, from July 1, 2026, covered that with the `Notification` hook. A session that needed input fired it with `agent_needs_input`, and one that finished fired it with `agent_completed`.

**Dana:** One more worry. My turns used to fail on 429 errors even though I had usage left.

**Omar:** Are you a subscriber?

**Dana:** Yes.

**Omar:** Then 2.1.199 addressed it on July 2, 2026. For subscribers, transient server rate-limit errors were retried automatically with backoff, and the turn no longer failed on them. The change was limited to 429s unrelated to your usage limit.